Set Plugin Installation Setting is the write operation for installation settings in Anthropic's organization Plugins API. An installation setting says which members a Plugin is for, and this endpoint either sets one or changes an existing one on an organization-owned Plugin. The scope is the whole organization or a single RBAC Group. It is a POST request whose path ends in `{target}`:

```
POST /v1/organizations/plugins/{plugin_id}/installation_settings/{target}
```